The Office Agent session counts under `office_metrics` in the Claude API's Get Skill Usage endpoint (`GET /v1/organizations/analytics/skills`, Claude Enterprise plan, `read:analytics` scope) measure explicit activation only. A skill is activated when the model invokes it, or the user does so through the skill's slash command, and its instructions are read into context as part of that activation. Being installed or listed as available does not count. Neither does skill content that reaches the context preloaded, injected by a hook, or read as a plain file.